**Can I pass an element reference like "ref_7" to the `scroll` action in the browser toolset of Claude's beta Messages API? I assumed one action covers every kind of scrolling.**

No, the `browser` toolset in the Claude platform's beta Messages API splits scrolling into two actions. The `scroll` action scrolls at a position in the viewport, and its `target` must be a coordinate target (`type: "coordinate"` with `x` and `y` in viewport pixels). Bringing a specific element into view is the job of `scroll_to`, whose `target` is an element reference (`type: "ref"`). A reference such as "ref_7" therefore belongs in `scroll_to`:

```json
{ "target": { "type": "ref", "ref": "ref_7" } }
```

A `scroll` input takes a point instead:

```json
{ "scroll_direction": "down", "target": { "type": "coordinate", "x": 400, "y": 300 } }
```